# Code review: keeping Claude Haiku 5.5 requests append-only

A pull request for a chat service on the Messages API describes this request-building behavior:

- On each turn, rewrite the `system` prompt with the current turn number.
- Shorten older messages before sending.
- When the router moves a conversation from Claude Haiku 4.5 to Claude Haiku 5.5, send only the latest user message.
- Treat any response other than a 400 error as proof that the history was accepted intact.

The service sends thinking blocks, the content blocks containing the model's reasoning, back with each request.

**Comment on the first two items.** Both break the condition that keeps a Claude Haiku 5.5 thinking block valid. The `system` prompt, the `tools`, and each earlier message have to stay unchanged for the block to hold. Please make the conversation append-only: fix the system prompt and tool list for the conversation, leave earlier messages as sent, and add new content at the end.

**Comment on the router.** Sending only the last message throws away something that would otherwise survive. A conversation that goes from Claude Haiku 4.5 to Claude Haiku 5.5 keeps its reasoning, and routers and fallbacks should keep passing the entire history across a model change.

**Comment on the error handling.** The prefix check, which concerns whether the content before a thinking block is unchanged, can fail on Claude Haiku 5.5 with or without a 400 error. This code recognizes only the first case. It needs to identify and handle the second as well before merge.